**Why Claude became a channel member after posting a drafted message**

Suppose a Slack member asks Claude, in a direct message, to draft something for a public channel that Claude doesn't belong to. After the member signs off on the draft, the message appears in the named channel, and Claude is now a member there too, even though nobody ran an invite. Both results are expected in Claude Tag. The join is part of what happens when the member selects the **Approve and post** button on Claude's draft.